One-time items can distort GAAP earnings per share, which makes that figure less useful for forward estimates. For this reason the S&P Global tear-sheet skill in anthropics/financial-services tells Claude to prefer normalized or adjusted EPS wherever it is available. That EPS line appears alongside Revenue and EBITDA, each estimated for one fiscal year and the next, in the Consensus Estimates table of the Equity Research Tear Sheet.